**`stop_reason: "tool_use"` on an edit request**

`stop_reason: "tool_use"` marks a Messages API response in which Claude asks for a text editor action. Such a response can contain a `text` block describing the problem along with a `tool_use` block named `str_replace_based_edit_tool`. Performing the edit and returning its result fall to the application. A shortened example from `claude-opus-5-6`:

```json
{
  "stop_reason": "tool_use",
  "content": [
    {"type": "text", "text": "I found the syntax error in your primes.py file."},
    {
      "type": "tool_use",
      "id": "toolu_01PqRsTuVwXyZAbCdEfGh",
      "name": "str_replace_based_edit_tool",
      "input": {
        "command": "str_replace",
        "path": "primes.py",
        "old_str": "    for num in range(2, limit + 1)",
        "new_str": "    for num in range(2, limit + 1):"
      }
    }
  ]
}
```